**Knowing that the work restarted, and when it ended**

After granting a stalled grant-research agent more money, a nonprofit's data analyst sleeps five minutes in her script and hopes the job is done. She wants real signals.

Claude Managed Agents (beta) provides them through the session's event stream. After raising the session budget (the spend cap) with `sessions.update`, reopen the stream. A `session.status_running` event marks the resume, `agent.tool_use` events show continued work, and `session.status_idle` marks the stop. With the Python SDK (`anthropic>=0.121.0`):

```python
import anthropic

client = anthropic.Anthropic()
BETAS = ["managed-agents-2026-04-01"]

with client.beta.sessions.events.stream(session.id, betas=BETAS) as stream:
    for ev in stream:
        if ev.type == "session.status_running":
            print("[resumed]")
        elif ev.type == "agent.tool_use":
            print(f"[{ev.name}]")
        elif ev.type == "session.status_idle":
            print(ev.stop_reason.type)
            break
```

A stop reason of `end_turn` means the agent finished, while `budget_reached` means the cap fired first. A Claude Cookbook run (default model `claude-sonnet-5-5`) finished at a list cost of $1.83 under a $5.00 cap.